**EFS limits on buckets and workspaces**

Enterprise Frontier Safeguards (EFS), in beta on Claude Platform, comes with caps set by Anthropic on how many customer-owned storage buckets and how many workspaces you can have. Exceeding either cap fails silently: data stops short of your Google Cloud Storage bucket, and the Claude Console displays no error. Anyone who wants more than one bucket or many workspaces should speak with their Anthropic account team before selecting the bucket in the Console or attaching it with the Admin API.